**Q: In auto mode, can my host application tell the permission classifier something about a tool result?**

It can, through a `PostToolUse` hook. Version 0.3.236 of the Claude Agent SDK for TypeScript let these hooks return `hookSpecificOutput.classifierContext`. The value is a short note about the tool call's result, asserted by your host, and the auto mode permission classifier reads it alongside that result.

The relevant fragment of the hook's return value looks like this, with your own text as the note:

```ts
{
  hookSpecificOutput: {
    classifierContext: "Output came from the local test fixture."
  }
}
```

Keep the note brief and tied to the call that just ran. It accompanies the result and does not replace it.